Five questions are asked of every origin/destination pair when a Data Processing Agreement involves cross-border transfers. What regime applies? Is an adequacy decision in force? Which transfer mechanism is required or available? Is a transfer impact assessment, or an equivalent, required? What supplementary measures might be needed? Claude is directed to answer all five for each pair by the `dpa-review` skill, which is part of the privacy-legal plugin in Anthropic's claude-for-legal repository.